A museum's digital producer, Kenji, has written a long briefing for a visitor-help agent: gallery layouts, tone of voice, and exhibit notes in Japanese and English. He wants the agent to carry all of it as standing instructions and wonders whether it is too big.

The place for it is the `system` body parameter of the Claude API's Create Agent endpoint (`POST /v1/agents`) for Managed Agents. This optional field takes a string or null and sets the agent's system prompt. It accepts up to 400,000 bytes of UTF-8 text.

The limit counts bytes, not characters, and Japanese characters take several bytes each in UTF-8. Kenji can measure his briefing in Python before sending it:

```python
size = len(briefing.encode("utf-8"))
print(size <= 400_000)
```

Create Agent is a beta endpoint, so the request needs `managed-agents-2026-04-01` in its `anthropic-beta` header.